For months, every pull request in Ingrid's GitHub repository received automated review comments. On Tuesday they stopped appearing. Nobody had touched the review settings; the only related change was a sign-off policy file that a teammate merged as a trial.

That file explains it. Once `.claude/approvals.yml`, the policy file for Claude Approvals, is on the default branch, automatic Code Review reviews normally stop on a pull request unless a matching rule names the `claude/code_review` classifier. This holds for enforced policies and also in observe mode, where the check reports what the policy would decide. A trial therefore has the same effect.

To keep automatic reviews, Ingrid adds `claude/code_review` to a rule in the policy that matches her pull requests. Both agents belong to Claude Ship on Team and Enterprise plans; Claude Approvals is in public beta and bills for classifier runs and the Code Reviews that a policy asks for.